**Glossary: scope and data handling terms for Claude batch processing**

**Message batch.** A group of Messages API requests submitted together to the Message Batches API at `/v1/messages/batches`. Each request in the group is handled independently, and results can be retrieved when processing has ended for all of them.

**Supported API.** The interface whose requests can be batched, which is the Messages API. Managed Agents has no batch processing.

**Asynchronous processing.** Work that takes place after submission and gives no immediate response. Most batches finish in under 1 hour, and some take up to 24 hours.

**Server-side storage.** The place where a batch's data waits. Since the developer submits at one moment and collects at a later one, Anthropic's servers have to hold both the inputs and the outputs until the batch is complete and its results are retrieved. The feature cannot work without this storage.

**Retention period.** The longest time that request and response data from a batch is stored, which is 29 days. The count starts when the batch is created, the moment recorded in `created_at`. The end of processing, recorded in `ended_at`, does not start or extend it.

**Zero data retention (ZDR).** A data handling option for which batch processing is not eligible. The two reasons are the required asynchronous storage and the 29-day retention described above.

**HIPAA eligibility.** A status tracked separately from ZDR. For `/v1/messages/batches` the answer is the same: not eligible.

**Workspace isolation.** The rule that a batch belongs to the Workspace where it was created. Only API requests in that Workspace, or users with permission to view Workspace batches in the Console, can access it.